When a React component that listens to Zoom Video SDK for Web events unmounts, its listeners should always be taken off the client. The usual arrangement puts `client.on('peer-video-state-change', handler)` in the body of a `useEffect` hook, sets the dependency array to `[client]`, and has the effect return a function that unregisters that same handler. The call that does the unregistering is `client.off`:

```javascript
return () => {
  client.off('peer-video-state-change', handler);
};
```